Ahmed is organizing a lunchtime workshop where colleagues at his publishing company will build a tool that lets Claude answer questions from a set of documents. His invitation tells everyone to bring an Anthropic API key, and he wonders whether that covers it.

It does not. The workshop follows the Claude Cookbook guide on Retrieval Augmented Generation (RAG), published by Anthropic on July 2, 2024, and running it requires two API keys: one from Anthropic and one from Voyage AI. Two services are involved in the Python notebook. The `anthropic` library interacts with Claude, and the `voyageai` library generates the embeddings that the basic RAG system uses alongside its in-memory vector database. Ahmed should add the Voyage AI key to his invitation. He can also warn attendees that running the evaluations in full may hit rate limits, depending on their usage tier.